**Is the extra thinking Claude Opus 4.8 does after each of my messages just waste? My coding sessions run for hours and I'd like to know what I'm paying for.**

It's a trade-off rather than pure waste. Claude Opus 4.8 reasons more after user turns, and in long, interactive coding sessions that reasoning can improve three things: long-horizon coherence (staying consistent across an extended task), instruction following, and coding capability. The cost is higher token usage. Note the "can": the gains are possible, not promised for every session. If token efficiency matters as much as performance, reduce the number of interactions required and specify the task, intent and relevant constraints in your first turn.